A multiplayer game server generates dialogue for its characters, and all of its code is built on futures. Every Claude call in the project is written as `client.async()...`, and the developer would like a client whose calls return futures from the outset.

The Anthropic Java SDK has a client that is asynchronous from creation: the `AnthropicClientAsync` type, built with `AnthropicOkHttpClientAsync`.

```java
import com.anthropic.client.AnthropicClientAsync;
import com.anthropic.client.okhttp.AnthropicOkHttpClientAsync;

AnthropicClientAsync client = AnthropicOkHttpClientAsync.fromEnv();

MessageCreateParams params = MessageCreateParams.builder()
    .maxTokens(1024L)
    .addUserMessage("Write a greeting for a village blacksmith.")
    .model(Model.CLAUDE_OPUS_5_6)
    .build();

CompletableFuture<Message> message = client.messages().create(params);
```

It accepts the same options as the synchronous `AnthropicClient`, so existing settings can be expressed the same way. The difference lies in return types: most methods give back a `CompletableFuture`, and `messages().create(params)` returns `CompletableFuture<Message>` with no `async()` step.